A librarian who knows some Python wants to send one question to Claude and print the answer, before trying to get data back in a structured form. She is unsure how to make the call and where the reply's text is found.

The Claude Cookbook recipe "Prompting Claude for 'JSON mode'" (March 3, 2024) uses the Anthropic Python SDK, installed with `pip install anthropic`. It creates a client, calls `client.messages.create`, and reads `.content[0].text`:

```python
from anthropic import Anthropic

client = Anthropic()
MODEL_NAME = "claude-haiku-4-5"
message = (
    client.messages.create(
        model=MODEL_NAME,
        max_tokens=1024,
        messages=[
            {
                "role": "user",
                "content": "Give me a JSON dict with names of famous athletes & their sports.",
            },
        ],
    )
    .content[0]
    .text
)
print(message)
```

The recipe picks the legacy Claude Haiku 4.5 because other examples in it use prefill (ending a request with an assistant message), which current models reject with a 400.